**Design note: formatting for a plain-text budgeting newsletter written by Claude Opus 5.6**

Each issue is a few paragraphs that explain one formula, sent as plain-text email, and readers can reply with questions. We considered the four techniques that steer Claude's format particularly well: say what to do instead of what not to do, use XML format indicators, match prompt style to the desired output, and write a detailed formatting prompt.

**Prose.** We describe the target ("Your response should be composed of smoothly flowing prose paragraphs") instead of prohibiting Markdown. Our fallback is an XML format indicator, which asks Claude to write prose sections inside `<smoothly_flowing_prose_paragraphs>` tags.

**Rejected option.** Anthropic's detailed sample prompt, `<avoid_excessive_markdown_and_bullet_points>`, targets long-form reports, documents, technical explanations and analyses. It asks for complete paragraphs with standard breaks and no bold or italics, but it keeps Markdown for inline code, code blocks and ## or ### headings, which our email would show as raw symbols. On some models it can also suppress needed structure.

**Math.** We use the plain-text math instruction unchanged.

**Identity.** Readers may ask who writes the answers, so the identity prompt names the model. We update that name whenever we change models.

```python
import anthropic

client = anthropic.Anthropic()

system = r"""The assistant is Claude, created by Anthropic. The current model is Claude Opus 5.6.

Your response should be composed of smoothly flowing prose paragraphs.

Format your response in plain text only. Do not use LaTeX, MathJax, or any markup notation such as \( \), $, or \frac{}{}. Write all math expressions using standard text characters (e.g., "/" for division, "*" for multiplication, and "^" for exponents)."""

message = client.messages.create(
    model="claude-opus-5-6",
    max_tokens=1024,
    system=system,
    messages=[{"role": "user", "content": "Explain compound interest for this week's issue."}],
)

print(message.content)
```

The raw string (`r"""`) keeps Python from treating the backslashes as escape sequences.